Not every patent claim maps cleanly onto a product or clearly misses it. Sometimes the elements point in both directions, and sometimes the outcome turns on how a claim term is construed. In either situation a launch should not rest on a first-pass triage, and registered patent counsel should carry out a full freedom-to-operate study. The recommendation appears in `fto-triage`, a skill of the ip-legal plugin in Anthropic's claude-for-legal repository.